**`is_error` plus `INVALID_JSON`: reporting a rejected tool call**

A `tool_result` with `is_error: true` and an `INVALID_JSON` wrapper returns bad tool input to Claude for another try:

```json
{
  "type": "tool_result",
  "tool_use_id": "toolu_01...",
  "is_error": true,
  "content": "{\"INVALID_JSON\": \"<the unparseable input you received>\"}"
}
```

It replaces running the tool when `eager_input_streaming` input fails validation and the client still holds the `tool_use` block, as in raw SSE or a manual loop after `finalMessage()` (TypeScript) or `get_final_message()` (Python). A JSON library must build `content`, since concatenation leaves quotes unescaped.